Stuck on one line of a theater lighting-cue assistant, a Java developer has built the object that lets Claude decide how much to reason, and is now hunting for a wrapper class to put around it before adding it to the request.

No wrapper is needed. In the Claude API Java SDK, the `MessageCreateParams` builder has a `.thinking(ThinkingConfigAdaptive)` overload that takes the object as it is, with no union type to construct by hand. `ThinkingConfigAdaptive` selects adaptive thinking, the recommended mode for Claude 4.6+ models, in which Claude determines when and how much to think. Both classes live in `com.anthropic.models.messages`, the package used with `client.messages()`.

```java
import com.anthropic.models.messages.MessageCreateParams;
import com.anthropic.models.messages.ThinkingConfigAdaptive;

MessageCreateParams params = MessageCreateParams.builder()
    .model("claude-opus-5-6")
    .maxTokens(16000L)
    .thinking(ThinkingConfigAdaptive.builder().build())
    .addUserMessage("Order these cues for a sunset scene.")
    .build();
```